**When the authorization server is internal or blocks Anthropic**

Some MCP servers behind a Claude Enterprise MCP tunnel rely on an OAuth authorization server that is internal to your network or that keeps Anthropic out through a source-IP allowlist. Before adding the connector in the usual way, ask two questions. Does the tunnel have a route for that authorization server? If not, follow the procedure to set up OAuth sign-in instead of the usual steps. If a route exists, is split metadata in place? Without it, the replacement procedure is to set the Tunnel OAuth configuration.